Lucía, a policy researcher who scripts in Python, had an agent draft and revise `brief.md` over several rounds. Now she needs the finished text in a variable so that her script can print it.

In Claude Managed Agents (beta), she can rebuild the file by replaying the session's event log in order. The relevant events are `agent.tool_use` events whose `file_path` names the file. A `write` event sets the content outright, and an `edit` event swaps one string for another. With Anthropic's Python SDK, `client = anthropic.Anthropic()` and her existing `session`:

```python
BETAS = ["managed-agents-2026-04-01"]
content = ""
for ev in client.beta.sessions.events.list(session.id, limit=1000, betas=BETAS):
    if ev.type != "agent.tool_use" or "brief.md" not in str(ev.input.get("file_path", "")):
        continue
    if ev.name == "write":
        content = ev.input["content"]
    elif ev.name == "edit":
        content = content.replace(ev.input["old_string"], ev.input["new_string"], 1)
print(content)
```

After the loop, `content` holds the final version of the brief.